**Q: Does any Sonnet or Haiku version work with task budgets, or only particular ones? Same question for Opus.**

Only particular versions are listed. For task budgets (beta), the Sonnet models are Claude Sonnet 5.6 and Claude Sonnet 5.5, and the single Haiku model is Claude Haiku 5.5. All three appear on every platform that offers the feature.

On the Claude API the Opus models are Claude Opus 5.6, 5.5, 5, 4.8 and 4.7. Opus coverage is narrower on Microsoft Foundry hosted on Azure, which does not list Claude Opus 5.6 or Claude Opus 4.7. A task budget tells the model how many tokens it has for a full agentic loop. It is advisory, goes in `output_config.task_budget` on the Messages API, and requires the beta header `task-budgets-2026-03-13`.